`items` is the read-only list returned by `anthropic_beta_effective_spend_limits`, the data source in the public beta Anthropic Terraform provider that reports members' effective spend limits. Every item in the list has nine read-only attributes: `actor`, `amount`, `auto_raise`, `currency`, `period`, `period_to_date_spend`, `scope`, `source` and `spend_limit_id`.

```hcl
data "anthropic_beta_effective_spend_limits" "all" {}

output "amounts" {
  value = [for row in data.anthropic_beta_effective_spend_limits.all.items : row.amount]
}
```